**Q: One of my tools runs close to its time limit. Would turning on async tools in Claude Managed Agents buy it more time?**

Generally it won't. In a session with async tools (beta), every tool call keeps its time limit. What the feature changes is who waits for the result: a short script, written by the agent and run on Anthropic's servers, waits in the agent's place, so the agent can keep working and replying to messages.

There is one exception. Calls that run as MCP Tasks don't keep that time limit. Unless your tool's call runs as an MCP Task, plan for the same limit that it has in a session without async tools.